**Q: Tines quotes "100x faster" for its agents. I take it that means every workflow executes 100 times faster?**

No, the figure is about time-to-value, and it comes from one example. Stephen O'Brien, Product lead at the workflow automation company Tines, said the Tines Agents feature, which runs on Claude Sonnet, can reduce the time spent building workflows because the AI "can do the plumbing on the fly when running." He cited one case study in which a 120-step workflow was converted to a single-step agent with comparable results, and said: "This corresponds to a 100x time-to-value improvement." The saving he described is in building time, not execution speed.